Halfway through a session, a children's story generator on Claude Haiku 5.5 needs to tell Claude to wind the tale down for bedtime. The current code tacks that rule onto the system prompt. Because Claude Haiku 5.5 has preserved thinking, editing `system` invalidates every thinking block already produced, and the request fails the prefix check, the comparison of what preceded each block.

Instead, leave `system` exactly as it was and append the instruction as a system message: an entry in `messages` with `role: "system"`, placed at the end and left there in later requests. Earlier thinking stays valid because nothing ahead of it moved. This method is for the developer's own instructions. Text that other people can edit is an exception and is handled differently, so it shouldn't simply be appended this way.